Developers whose repositories sit on a self-hosted GitHub Enterprise Server instance don't have to configure each repository before running Claude Code cloud sessions or receiving automated code reviews. On Team and Enterprise plans, the work happens once, at the organization level, when an Owner connects the instance. From then on, a developer opens a cloud session either at claude.ai/code or by running `claude --cloud`.